In the claude-api skill's `/claude-api latency-optimize` workflow, nothing billed runs without a yes from the user. A budget that the user names serves as approval for every run inside it and for nothing beyond it. Agreeing to a sibling workflow, such as `cost-optimize` for reducing Claude API spend, only starts that workflow. Its own sign-offs and its own billed runs still need separate approval.